**Cutting down on malformed tool calls before release**

When Claude calls a tool incorrectly, the usual cause is that it lacked enough information to use that tool. A developer working with the Claude API has two changes available, both in the tool definition. The first supplies the missing information: during development, expand the `description` values with more detail. The second makes every completed call match the tool's `input_schema`, the JSON Schema for its parameters. That second feature is strict tool use, switched on by adding `"strict": true`.